Phase 1, data extraction, of the pitch-deck skill's Template Population Workflow in anthropics/financial-services begins with a backup. Claude copies the original template to `[filename]_backup.pptx` before any modification, because direct XML editing or unexpected errors can corrupt files. The skill then has Claude identify all source materials (Excel, CSV, PDF reports, Word documents, databases, web sources), extract the relevant data points, validate all numbers against the original sources, convert figures to the primary unit and currency used in the template, and note any calculations that need verification.